Kwame maintains automation for a property management firm. He is setting up a saved request in his API testing tool to retire a tenant-FAQ agent that runs Claude on Amazon Bedrock, and he is staring at two empty header rows, unsure which version date and beta label to type.

For Claude Managed Agents on Amazon Bedrock, the request he wants is the beta Archive Agent call, `POST /anthropic/v1/agents/{agent_id}/archive`. Anthropic's example of that call sends these two header lines:

```
anthropic-version: 2026-10-21
anthropic-beta: managed-agents-2026-04-01
```

The two dates differ, so Kwame takes care not to swap them: `2026-10-21` is the value of `anthropic-version`, and `managed-agents-2026-04-01` is the value of `anthropic-beta`. Both headers are optional on this endpoint. The example also signs the request with AWS credentials, which he configures in addition to these headers.